Use of the code execution tool in the Claude API depends on the kind of request. A supported model such as `claude-opus-5-6` reaches for it when asked for data analysis, file parsing, visualization, algorithm execution or simulation, since these benefit from computation or file handling. Factual, conversational or creative requests are answered directly, and so are simple translations, even though the tool is present in the request.